**How do I make my Zoom app's webview fill the whole camera feed, or just sit across the bottom of it?**

Start camera mode, then size the webview from the `renderTarget` in the `zoomSdk.config()` result. The Layers API reference in the partner-built Zoom plugin (Anthropic's knowledge-work-plugins repository) does it this way:

```javascript
const config = await zoomSdk.config({ /* ... */ });
await zoomSdk.runRenderingContext({ view: 'camera' });

await zoomSdk.drawWebView({
  x: 0,
  y: 0,
  width: config.media.renderTarget.width,   // Default: 1280
  height: config.media.renderTarget.height,  // Default: 720
  zIndex: 2
});
```

For a partial overlay covering the bottom third of the camera, give fixed values instead:

```javascript
await zoomSdk.drawWebView({
  x: 0,
  y: 480,
  width: 1280,
  height: 240,
  zIndex: 2
});
```